**What happens when Claude hits an "are you human" check while browsing? Does it just click through?**

Claude is designed to ask you before it tries a CAPTCHA or other human check in the built-in browser. Claude Desktop gives you three choices:

- **Let Claude try** gives Claude permission to attempt the check.
- **Go to the page** lets you complete it yourself. Tell Claude when you're done.
- **Dismiss** has Claude leave the check alone.

**Let Claude try** isn't offered on every site or in every task, and on Team and Enterprise plans an owner has to allow it first. Whichever option you pick, you are responsible for following each site's terms, including any limits on automated access.